After a decade in retail management, Tobias is thinking about logistics but isn't ready to apply anywhere. He wants to explore which roles exist and learn something about the companies that hire for them, and he asks whether a job search add-on for Claude is useful before an active hunt begins.

According to its Claude marketplace listing, the Indeed integration is intended for more than finding a vacancy. The listing says it streamlines the job search process by bringing Indeed's job database and company information directly into Claude conversations, and it names three uses: career exploration, job searching and employment research. Tobias's questions fall under the first and third. To try it, he would add Indeed from its listing on claude.com with the "Add to Claude" link and raise his questions about logistics roles and employers in a Claude conversation.